Redaction of advisor results in Claude Managed Agents (beta) hides the advice on every client surface, replacing it with `[{"type": "redacted"}]`, while the agent still reads the full advice server-side. Whether it applies is the policy of the advisor model, the model that the primary thread consults. That policy can change with no change to the API, so client code should handle both `text` and `redacted` blocks. Clients can't send `redacted` blocks themselves: an event containing one is rejected with a 400 validation error. Amazon Bedrock has no advisor models.